Sometimes a second line of work needs everything said so far in a Claude Code conversation, yet you want to stay where you are. Copying the conversation into a new background session meets that need, and `/fork` is the command that does it. Text after the command becomes a prompt the copy begins on right away; a bare `/fork` leaves the copy in agent view until it receives one. With agent view turned off, you get a forked subagent in place of the background session.